A security reviewer has an afternoon to audit the merchant agent from Anthropic's repository anthropics/commerce-agents. She wants to start with the code that stands between a proposed edit to a listing or campaign and that edit going through.

The file to open is `gates.py` in the `merchant_agent` package. It holds listing and campaign provenance, and the options hold, under which a family listing (a listing with variants) is priced and restocked per variant. It also holds the apply gate and the discard gate for staged changes, and the text of the staging reminder. These gates sit alongside the repository's rule that every merchant write is staged until a person approves it. For a full picture she also reads `changes.py`, where `check_guardrails` runs at staging and again at apply.